Clicking **Add key** a second time on claude.ai starts a retry after a customer-managed encryption key (CMEK) couldn't be added. The dialog box comes up holding the details from the earlier attempt. Three actions finish the retry: select the checkbox, click **Continue**, and click **Add**. Since the failure came from the check on the key, find the cause for AWS KMS, Google Cloud KMS, or Azure Key Vault before retrying.